Someone stuck on OAuth or signatures for the Zoom Meeting SDK is directed to the `zoom-oauth` skill. Screening out low-readiness devices or networks on the web, ahead of Meeting SDK init and join, is the job of `probe-sdk`. Quick troubleshooting starts with the 5-Minute Runbook in `RUNBOOK.md`, before any deep debugging. All three pointers come from `build-zoom-meeting-sdk-app`, the Meeting SDK reference skill in the partner-built Zoom plugin in Anthropic's knowledge-work-plugins repository.